Last year a campground booking app changed how it numbers pitches, but a few older reservations still carry the former codes. The developer's instructions for Claude are sprinkled with "before the switch" and "as of this season" remarks, and she isn't sure whether to erase them all.

Her instructions are an Agent Skill, and one of its core-quality checks says it should hold no time-sensitive information unless that information sits in an "old patterns" section. That leaves two options for each dated remark: remove it, or move it there. Seasonal asides can go. The former codes are still useful, so they get a labeled home in `SKILL.md`:

```markdown
## Pitch codes
Use zone letter plus number, such as B-14.

## Old patterns
Older reservations use numeric codes, such as 214.
```

The main instructions now describe only the current scheme.